Nothing the Compliance API returns about your Access Transparency events should be believed on arrival. A response earns trust only after your own systems have tested it against material you already possess. One piece is the string you build by appending your organization UUID to `axt.anthropic.com/`. The other is the signed commitment to the log's entries that you stored when you last ran the checks. These are called the origin and the checkpoint, and they anchor customer-run verification of the transparency log, which is in beta.